**Ending a runaway loop without losing the answer**

An agent loop on the Claude API may keep going without ever finishing. Halting it from code solves that problem bluntly, but a halt alone leaves the task with no answer. Warning the model one turn ahead that only a single call remains gives it the chance to write its reply. The halt is a cap on calls per task, the warning is a last-call message, and the two are meant to be used together.